**Q: Does the Code Modernization plugin only count which commands I ran, or does it also measure how the modernization turned out?**

Its telemetry counts outcomes too, as whole numbers. The Code Modernization plugin for Claude Code uses these keys:

- `rules`, `p0`: business rules found, and the critical ones among them.
- `rev_ok`, `rev_wrong`: rules a person confirmed, and rules a person marked wrong.
- `eq_cases`, `eq_diff`, `eq_appr`: old-versus-new comparison cases run, differences or missing outputs nobody approved, and differences a person approved.
- `v_proven`, `v_partly`, `v_not`: modules judged PROVEN, PARTLY PROVEN and NOT PROVEN.
- `sec_crit`, `sec_high`: critical and high security findings.

Only the counts are sent, never code or file or system names.